A developer can still block hosts for Claude Code's sandboxed commands after an organization has locked the network allowlist with `sandbox.network.allowManagedDomainsOnly`. The lock makes the sandbox honor only managed allow entries, yet blocked domains keep combining across all the settings sources loaded in the session. The list that is always combined this way is `sandbox.network.deniedDomains`.